While building a training lab for penetration testers, a developer sees two model IDs, `claude-fable-5-2` and `claude-mythos-5-2`, and asks her manager whether the second is a stronger model that she can simply switch to.

Claude Mythos 5.2 has the same capabilities as Claude Fable 5.2. Who can use it is different: Claude Mythos 5.2 is limited to organizations verified through one of Anthropic's verification programs, such as the Cyber Verification Program. Changing the model string is therefore not enough for an unverified organization.

Her company has two ways to request access. It can apply to the verification program that covers its use case, or it can contact its Anthropic account team. In the meantime, she can build on Claude Fable 5.2, which requires no access approval on the Claude API.